**Troubleshooting Vendor Negotiation Prep in Claude Cowork**

**The Operations plugin is not available to add.**
If an admin manages plugins, the Operations plugin might not be available yet. Skip that step. The prompt that asks Claude Cowork for a redline table (the changes between the current agreement and the renewal proposal) and a negotiation brief runs without the plugin.

**Cowork is not reaching your systems.**
Cowork works directly with outside tools through connectors, which are set up under Customize → Connectors. You decide the permissions and access.

**The contract files are missing.**
Connect Google Drive. It pulls the signed agreement, the renewal PDF and the comparable quotes out of the procurement folder.

**The brief opens from list price.**
Connect Brex, which brings in current spend with the vendor so the negotiation starts from the real number.

**The brief ignores what the business wants.**
Add the Slack connector. It is optional, and it draws stakeholder asks and pain points from the vendor channel.

**The draft does not read like your team's briefs.**
Drop an example you like into the working folder. Cowork matches its structure and voice.

**You can't tell which parts of the draft need checking.**
Add this to the prompt:

```
flag anything you're not confident about
```

The flagged items tell you where to begin when you review the draft.